**Extension points in Claude Commerce Agents**

`PresentationExtension` is how domain-specific UI is added to the agents in Anthropic's commerce-agents repository, and the example verticals ship seven of them. New flows take a different form: each is a directory containing a `SKILL.md`, placed under the `skills/` folder of either the shopping agent or the merchant agent. Identity comes from three fields on either config, `brand_name`, `assistant_name` and `brand_voice`.

```python
from shopping_agent import ShoppingAgentConfig

config = ShoppingAgentConfig(brand_name="Your Store")
```